A team building on Claude Managed Agents (beta) can keep its agent and environment definitions under version control as files, rather than inside C# application code. That is the recommended arrangement. Since agents are persistent and are referenced by ID, the application is left with the job of starting sessions against resources that already exist. Creation in code is reserved for when it can't be avoided, and it then goes in setup with the IDs stored. The command that syncs the definition files is `ant apply`.